US Data Zone Standard is a deployment type that Claude in Microsoft Foundry deployments hosted on Azure can use. It keeps inference within the United States. On Foundry it takes the place of `inference_geo`, the Messages API parameter that selects the inference geography on the first-party Claude API, since that parameter is not applicable to Claude in Microsoft Foundry.